"When did our keys start being able to invite people?" The question comes up in a postmortem at a company that builds a chess-coaching app, and the developer writing it up has been guessing from the dates in chat threads.

The record exists in the Activity Feed of the Compliance API. In a Claude Console organization, API keys can't perform the Admin API's sensitive actions, such as inviting someone, unless **Allow API keys to perform sensitive actions** is on. A change to that setting, whether on or off, is recorded in `claude_organization_settings_updated` as an update named `api_key_sensitive_actions_enabled`.

The developer should look through the feed for `claude_organization_settings_updated` and pick out the `api_key_sensitive_actions_enabled` updates. The setting itself is on the Security page in the Claude Console. While it is on, someone who finds a leaked key can perform sensitive actions as well.